A graduate student in development economics is asked by his supervisor whether a well-known Indian education nonprofit has rigorous evidence behind its teaching, or only a good reputation. For Pratham, the Claude customer case study points to two kinds of outside support. First, it says that Pratham's methods have been validated through more than 10 randomized controlled trials, including studies by MIT's J-PAL. Second, it says that the World Bank has recognized the Pratham method as one of the best investments in education. The student can report both claims as the case study's own and note their scope: the trials and the World Bank recognition concern Pratham's methods, while the results for its Claude-powered Anytime Testing Machine are reported separately, as accuracy figures and assessment counts.